Cost information is the subject of four tools in MuleSoft's plugin listing in the Claude marketplace. Going by their names, they cover an overview (`fetch_cost_overview`), instances (`fetch_cost_instances`), a time series for an instance (`fetch_cost_instance_timeseries`) and optimization recommendations (`fetch_cost_optimization_recommendations`). The product offering these four tools is the MuleSoft MCP server, with MCP short for Model Context Protocol.